**Q: I'm setting up a Claude Code self-hosted runner for the first time. I put `mcpServers` in `settings.json` and none of those servers show up. Will the logs tell me anything?**

They will, and the cause is the location: `mcpServers` in `settings.json` is ignored there. Claude Code 2.1.352 (December 17, 2026) added self-hosted runner log warnings for this and for other configuration problems:

- a broken `managed-mcp.json`
- invalid managed settings
- `mcpServers` in `settings.json`
- a host's MCP server that fails or needs a sign-in

On 2.1.352 or later, read the runner's log first when an MCP server is missing, since each of these cases produces a warning there.